**Why is there no `X-Api-Key` line in my `ant` debug output?**

*I was sure the key went in `X-Api-Key`, so I looked for that header after running `ant --debug beta:agents list`.*

Look at `Authorization` instead. The `ant` CLI sends your Claude API key there as a bearer value, and the debug output masks the key itself:

```text
Authorization: Bearer <REDACTED>
```

`X-Api-Key` comes into play when a proxy or gateway requires it. In that case, on the latest version of `ant`, add the line `X-Api-Key: <key>` to `ANTHROPIC_CUSTOM_HEADERS`, then unset `ANTHROPIC_API_KEY` and `ANTHROPIC_AUTH_TOKEN` so that `Authorization` isn't sent too. With `--profile`, that line is ignored unless you pipe in a key or token. Custom headers are unavailable on Claude Models on Google Cloud (Anthropic managed).